**"Use a workspace without EFS" when you're on Amazon Bedrock**

*A step in the Claude Platform pages on Enterprise Frontier Safeguards tells me to use a workspace without EFS. What do I provision for that in Bedrock?*

Nothing new. On Amazon Bedrock, a platform meets that instruction by sending the requests without a project, so only the end customer's user profile ID goes along. Projects on Bedrock correspond to workspaces that have Enterprise Frontier Safeguards (EFS) on, and customers without EFS don't need one. Requests sent this way are outside EFS, and any that are retained are stored and reviewed by Amazon. Apply the substitution only where it's intended: a request with no project can be served without EFS and return no error, so EFS traffic must always name its project.